An internal help desk tool written in Java has a new Claude model's name as plain text, and the installed SDK has no constant for it yet. The developer wrote a small helper class whose only job is converting that text into a `Model` object before each request is built.

With the Anthropic Java SDK, that helper isn't needed for this field. `Model` is an enum-like class, an open type with an `of(String)` factory method that accepts any string. Builder methods that take such types often have a `String` overload that calls `of(...)` internally, and `model` on `MessageCreateParams.builder()` is one of them:

```java
import com.anthropic.models.messages.MessageCreateParams;

MessageCreateParams params = MessageCreateParams.builder()
    .model("some-new-model") // same as .model(Model.of("some-new-model"))
    .maxTokens(1024L)
    .addUserMessage("How do I reset my printer?")
    .build();
```

The name `some-new-model` is a placeholder. These overloads are common but aren't promised for every builder method, and they are mainly meant for values the SDK doesn't include yet.